**My sync job caches only the names of our Claude Enterprise tag keys, like `cost_code`. Is there any reason to store the `tkey_` strings too?**

Store them if the job ever adds values. A project tag key, the reporting category in the project tags beta, has two identifiers, and different Admin API requests use different ones. The `key` name, such as `cost_code`, is what you send to set or remove a claude.ai project's tags. The `id` is what you send to add a value to that tag key's list, as in this Python SDK call:

```python
import anthropic

client = anthropic.Anthropic()

tag_value = client.beta.organization.apps.project_tag_keys.values.create(
    "tkey_011CApj74oBi3YEPAowfXi4W",
    value="CC-4410",
)
```

Listing your tag keys returns both fields.